# Troubleshooting: sign-in problems with a Claude apps gateway

**Sign-in or token refresh fails behind an ingress.** Look for a redirect. Claude Code doesn't follow redirects on requests to the gateway's device-authorization and token endpoints, so an HTTP-to-HTTPS rule or a host-canonicalization rewrite that catches those requests breaks both sign-in and refresh. Change the ingress or load balancer so that it doesn't redirect them.

**Developers run into the sign-in limit together.** The gateway's sign-in limit is per IP address. If a load balancer appends each client's address to the `X-Forwarded-For` header and its source ranges aren't listed in `listen.trusted_proxies`, all developers share one limit. The same gap shows elsewhere: audit events carry the load balancer's IP, and that IP is what the gateway uses for your `access_control` lists. List the load balancer's source ranges in `listen.trusted_proxies`.

**Claude Code refuses a gateway on your own public address space.** At sign-in, Claude Code rejects a gateway hostname that resolves to a public IP address. An organization whose internal network uses public IPv4 space that it owns can declare the block in the `gatewayInternalNetworks` managed setting. Listing it isn't sufficient by itself, because the gateway and the user's machine both have to be inside that block. Check both addresses. If no single block covers the two, move the gateway to a private address.

**A developer is asked to sign in after changing gateways.** This is expected. Claude Code holds one gateway sign-in for each `CLAUDE_CONFIG_DIR` directory, so moving to a different gateway means signing in again.